**Whose deprecation calendar applies on Google Cloud?**

The Claude API's calendar does. Claude Models on Google Cloud (Anthropic managed) follows the same model lifecycle schedule, so plan migrations around the Claude API's deprecation dates. One model on its list is already marked deprecated: Claude Opus 4.5, called with `claude-opus-4-5-20251101`. That ID ends in a date, as does one other on the list, `claude-haiku-4-5-20251001`, which belongs to Claude Haiku 4.5.